A contractor inherits a hotel-booking agent written in Python against the Claude API. Appended to its system prompt is a generated list of every tool, added by a predecessor who wanted to be sure the model knew its options:

```python
tool_recap = "\n\nAVAILABLE TOOLS:\n" + "\n".join(
    f"- {t['name']}: {t['description']}" for t in TOOLS
)
```

This list can be deleted. The tool schemas passed in the `tools` parameter are already rendered into the request, so restating them in prose only inflates the prefix, the input sent ahead of the conversation. In the Claude Cookbook's cost optimization guide (August 9, 2026), dropping such a recap from an insurance claims agent reduced input from 2,517 to 2,125 tokens, a saving of 392. If tool selection goes wrong afterwards, the fix belongs in the tool names and descriptions themselves.